"Thinking is disabled," where it occurs in a Claude API error, covers both ways of turning thinking off: `{"type": "disabled"}` and `{"type": "between_tools"}`. These errors are 400 responses of type `invalid_request_error`. One example follows, with `{level}` standing for the effort requested:

```text
output_config.effort '{level}' is not supported when thinking is disabled on this model. Use effort 'high' or below, or enable thinking.
```

Claude Sonnet 5.5 returns it for `"between_tools"` at `xhigh` or `max` effort.